**`ANTHROPIC_BASE_URL` in Claude Code**

`ANTHROPIC_BASE_URL` overrides the API endpoint so that Claude Code routes its requests through a proxy or gateway. The override has a side effect: Claude Code's Remote Control feature is disabled whenever the variable points at a host other than `api.anthropic.com`. Remote Control is likewise disabled on Amazon Bedrock, Google Cloud's Agent Platform, and Microsoft Foundry. The URL below is a placeholder.

```bash
export ANTHROPIC_BASE_URL="https://proxy.example.com"
claude
```